**Q: I believe the Anrok plugin also lets Claude pull nexus status and currency rates, apart from the transaction and customer tools. Am I remembering that correctly?**

You are. The Anrok plugin's tool list in the Claude marketplace includes get_nexus_status and get_currency_conversion_rates, and there is a third tool outside the main groups, list_jurisdictions. These three sit apart from the plugin's tools for transactions, certificates, filings, customers and products. Nexus status is also named in the plugin's description as one of the kinds of Anrok data Claude can read once Anrok is connected.